On a freshly set up workstation, an Anthropic SDK program aimed at Claude Models on Google Cloud (Google managed) needs a way to authenticate to Google Cloud. Local development calls for the gcloud CLI, so installing it is the first step. A developer might then have to run `gcloud auth application-default login`. That command sets up what the SDK client authenticates with, which Google Cloud calls Application Default Credentials.